**A Claude Code subagent that starts with the whole conversation**

When a subagent needs everything discussed so far, along with the prompt cache, Claude Code offers a forked subagent. The subagent type that gives this inheritance is `subagent_type: "fork"`. Forking became enabled by default in version 2.1.232 (August 13, 2026). Background execution became the default in the same release for agent spawns in interactive sessions, a change that covered non-teammate spawns only.